**I'm used to schedulers that take `@daily` or a seconds field. Those should be fine for a Claude agent deployment in Terraform too, right?**

No. The `schedule.cron.expression` attribute of the Anthropic Terraform provider's `anthropic_beta_deployment` resource takes a plain 5-field POSIX cron expression, and extended cron syntax is not supported. That rules out seconds fields, year fields, and the special characters L, W, # and ?. Predefined shortcuts such as @daily are not supported either.

Write the schedule out in the five standard fields of minute, hour, day-of-month, month and day-of-week. The pattern "0 9 * * 1-5", for instance, covers weekdays at 9am.